Spanish-language questions are the weak spot of a Claude-powered board-game rules assistant. Whichever game the developer improves coverage for, English cases climb and Spanish ones lag. In several transcripts the correct rule sits in the reference files, yet the model never opened the right one.

The Claude API hill-climbing workflow (`/claude-api hillclimb`) labels such failures "structural" when it categorizes what remains after a stall. Any of three signs points to this bucket:

- The content exists in the artifact (the material being tuned), but the model did not reach it.
- The same review finding recurs across rounds.
- One dimension, such as a language or a provider, underperforms regardless of which feature is targeted.

The rules assistant shows the first and third signs. Structural failures call for reorganizing the artifact, since adding more of the content that goes unreached does not address them.